`memo_task.md`, the weekly memo prompt of the Research Desk in Anthropic's anthropics/cwc-workshops repository, has the agent read the desk memory under `/companies/` before it checks for new SEC filings. The desk memory is the shared memory store of this Claude Managed Agents workshop sample. Reading it shows the agent two things: what the desk already knows, and which filing each company note covers.